**Thinking and speaking: two separate controls on Claude Opus 5**

Output from Claude Opus 5 has two dimensions that developers adjust by different means. One is how much the model thinks. The other is how much it says to the user, and in what style.

The effort parameter governs thinking. At `low` and `medium`, Claude Opus 5 delivers strong quality using a fraction of the tokens and latency that higher settings consume, so these levels serve as the primary control for token cost and response time and can be used liberally wherever quality holds. Effort does not govern the visible answer. Lowering it can shrink thinking volume while failing to shorten the response reliably.

The prompt governs speaking. Because default user-facing responses from Claude Opus 5 are longer than those of prior Opus models, a product that wants brevity must request it. A short instruction is effective, such as this one for a user-facing multi-turn product:

```text
Keep responses focused, brief, and concise. Keep disclaimers and caveats short, and spend most of the response on the main answer. When asked to explain something, give a high-level summary unless an in-depth explanation is specifically requested.
```

When the system prompt is long, that instruction is paired with a brief reminder near the end of the prompt:

```text
<tone_preference>
Keep outputs reasonably concise.
</tone_preference>
```

Prompting also works in the opposite direction. In agentic work, narration means the progress updates that the model writes for the user during a task. A developer who wants more of them from Claude Opus 5, or wants them in another style, describes explicitly what an update should look like and provides examples. Positive examples of the desired style tend to work better than instructions about what not to do.